# Upgrade checklist: self-hosted runner, Claude Code 2.1.352

The December 17, 2026 release carried two breaking changes for the self-hosted runner. Work through this list when upgrading.

- [ ] **Rewrite log alerts (breaking).** The phrases `may be severed` and `NOT reaching the child` were dropped from the log text. Point alerts at `WARNING` lines that contain `NOT delivered` or `never acked`.

- [ ] **Check worktree use (breaking).** With workspace trust, the `EnterWorktree` tool was changed to refuse two targets: a submodule, and a repository that the session didn't start with. Either use `cd`, or add the repository in your wrapper with this flag:

  ```
  --add-dir <path>
  ```

- [ ] **Read the new warnings.** The runner's log began flagging four problems: a broken `managed-mcp.json`, invalid managed settings, an `mcpServers` entry in `settings.json` (ignored in that file), and an MCP server on the host that fails or needs a sign-in.

- [ ] **Skip the backgrounding change.** On Bedrock, Vertex and Foundry, or with telemetry off, the release made commands over a minute old move to the background when a subagent has a message. `PostToolUse` hooks then see an empty success with no output. Self-hosted runners were excluded from this, as was `claude -p`. On machines where it does apply, `CLAUDE_CODE_DISABLE_BACKGROUND_TASKS=1` avoids it at the cost of disabling every background task.